**I thought bring-your-own storage meant S3 plus a mandatory key. Still true?**

A colleague told me that a customer holding their own Enterprise Frontier Safeguards bucket has to be on Amazon S3 and has to supply a key as well.

Your colleague is wrong on both points. With Enterprise Frontier Safeguards (EFS), the customer's bucket can be in Amazon S3 or in Google Cloud Storage. The key is a separate, optional choice, so the customer can hold the bucket alone or hold the bucket together with a key of their own. A key of their own matters when the customer needs to be able to revoke it, because whoever holds a key can revoke it for the traffic that uses it.